On call overnight, Yuki gets a message that some of Claude's AWS calls are failing even though CloudTrail shows the sign-in went through. She wants a short list of suspects before changing anything.

With an AWS role connected through Claude Tag's federated agent access, Agent Proxy signs each request using the role's credentials. When signing fails after a successful sign-in, Claude gets HTTP 502, and the rest of the `injection failed` reason says which of four causes applies:

- **A hostname with no usable region**, because the signing region is read from the hostname.
- **A public AWS page**, such as `checkip.amazonaws.com`. Its reason text can say that the hostname has no region.
- **A large request to a service other than S3 with no content hash**, meaning a body over 1 MB.
- **An S3 upload with signed chunks.**

Yuki asks Claude for the full reason text and matches it against this list.